The error "'inference_data_privacy' is not a valid field." is how the API refuses a write from the Anthropic Terraform provider when a beta value is missing; on reads, the same omission makes the `inference_data_privacy` block absent. The missing value is `efs-2026-10-01`, which belongs in `betas` on the resource, the data source or the provider block. A user who adds it to a resource's `betas` at a later point sees the block marked as known after apply in that plan, and it is read during the apply.